**$1000 in Claude API credits for approved researchers**

One thousand dollars of API credit is what an AI safety or alignment researcher can plan around after Anthropic approves an application for free credits. Anthropic adds the $1000 to the researcher's account. Larger amounts are possible, though approval of more credit is limited to rare special cases. The award comes from Anthropic's External Researcher Access Program.